Signals, such as a last-call message or the elapsed time, are counts that an application shows to a Claude model so it can pace itself. Their placement carries a risk. Some Claude models read harness text (text added by the application running the loop) inside or straight after a tool result as a possible prompt injection. Since this varies by model, the target model's behavior needs checking before any signal is added.